**Q: We've been sending telemetry to Honeycomb for a while, but honestly I'm not sure how well it matches our code. Can the Honeycomb plugin check that for me?**

The agent for that is `instrumentation-advisor`, included in the Honeycomb plugin from the Claude plugin marketplace. It is meant for users who want to improve their application's observability, and it works by analyzing the codebase against what Honeycomb actually receives. The agent scans the code autonomously. Its focus differs from that of the plugin's other agent, `honeycomb-investigator`, which is intended for an autonomous, multi-step investigation of a production issue using Honeycomb.